# Design note: which configuration follows a Claude Code session into the background

Claude Code can move, copy, or restart a conversation as a background session, one that runs without a terminal and is managed from agent view (`claude agents`, research preview). Each path treats the original configuration differently.

**Moving with `/background`.** The session's MCP servers, settings, and fallback model stay in effect because these launch flags carry through:

- `--mcp-config` and `--strict-mcp-config`
- `--settings` and `--setting-sources`
- `--add-dir`
- `--plugin-dir`
- `--fallback-model`
- `--allow-dangerously-skip-permissions`

Directories added mid-session with `/add-dir` come along too. The last flag in the list adds no privilege. It keeps the `bypassPermissions` permission mode reachable, and that mode still requires your acceptance of the bypass disclaimer to be on record.

**Copying with `/fork`.** A copy is either made or refused, never partial. If the session began with launch flags the copy wouldn't inherit, such as a `--tools` allowlist or a replaced system prompt, Claude Code says that it can't fork. A session dispatched from agent view forks normally, and its copy gets the original's agent definition and appended instructions. When agent view is turned off, `/fork` starts a forked subagent instead of copying the session.

**Resuming or restarting an `--agent` session.** The `--agent` flag makes a subagent you defined the session's main agent. On resume or restart, Claude Code restores that agent along with its tool restrictions. The lookup begins in the session's own directory, provided you have trusted that workspace, so a project-scoped agent loads even if you resume from elsewhere. When the agent no longer exists, the session proceeds with the default tools, and its transcript opens with a warning that names the missing agent.